**Worked example: how Claude Tag handles two messages that ask for nothing**

This example comes from Anthropic's August 13, 2026 announcement about Claude Tag, the product that adds Claude to a Slack channel.

**The situation.** Priya posts a theory about a bug. Devon posts evidence about the same bug. Neither has a free hour to run it down, and neither message is addressed to Claude or makes a request.

**Under the earlier design.** A lightweight classifier examined every new message in isolation and made a single yes-or-no call. Read alone, neither message is for Claude, so the classifier correctly did nothing both times.

**Under the updated design.** The classifier is gone, and Claude uses context across the channel to pick one of four moves:

- Reply inline, when the answer is short, verifiable and something the channel doesn't already know.
- Start deeper work in a thread, when a message deserves real time.
- Route the message to work it has in flight, when it adds to a workstream Claude already has open.
- Say nothing, when nothing is called for.

Here Claude takes the second move. It sees Priya's hypothesis and Devon's evidence, opens a thread with the investigation already under way, and brings in both engineers without an @-mention. Its actions stay inside the permissions, tools and scope that have been configured for it.

**Afterward.** Conversations in Claude Tag aren't walled off from each other, so when Devon posts an update, it lands in the right workstream. If two investigations turn out to be the same bug, that connection gets made.